`ProspectorCompany` queries in List Mode, the list-qualifying procedure of the Common Room plugin's prospect skill, can each cover up to 25 domains. Claude is instructed to combine the domains as an `or` group of `eq` clauses, where each clause is an exact match on `groupWebsite`. Once the results return, they are matched back to the rows of the seller's list by `primaryWebsite`, a field that the query requests. `ProspectorCompany` is the object type for companies not yet in Common Room.